When a user turn fails in Claude for Excel, PowerPoint, Word, or Outlook, an organization running its own OpenTelemetry collector (an option on Claude Enterprise and direct-provider deployments) can learn which exception occurred and which phase the turn had reached. Both details are attached to the turn's root span, `agent.query`. The class name of the exception is recorded as `error.name`, and the phase the turn was in when it failed is recorded as `agent.query_phase`.